**Rows 12, 13, and 17: ordering and the catch-all**

Rows 12 and 13 of the Security posture decision table (Compliance API daily check) share a condition: an `attestation` is present, and the newest stored `attested`, `changed`, `renewed`, or `cleared` activity is newer than its `attested_at`. Row 12 is Expected, because another activity has almost the same time and such changes can be stored in either order. Row 13 has no second activity, so it is Look into: contact Anthropic support once. Row 17 takes any other combination as Look into, flagged for review once.